An aquarium controller app lets hobbyists tell Claude to adjust dosing pumps and heaters. The code collects every tool call in a reply and executes it immediately. The developer asks whether a call that looks well formed can be salvaged from a reply flagged as malformed.

It shouldn't be. With strict tool use or structured outputs in the Claude Messages API, a response might in rare cases not match your schema. On models later than Claude 5.5, the `stop_reason` value `schema_enforcement_failed` can tell you when. The instruction covers the entire response: discard it, and run none of its tool calls.

Put the check ahead of the execution step. In this Python example, `execute_tools` is the app's own function:

```python
def run_requested_tools(response):
    if response.stop_reason == "schema_enforcement_failed":
        return None  # Discard; run nothing
    if response.stop_reason == "tool_use":
        return execute_tools(response.content)
```